Traces for a homework-planner assistant arrive on time, yet none of them includes the text of a question or of Claude's answer. The developer has reopened the export settings three times, and the option to include that text is still selected.

In Claude API OpenTelemetry tracing, a destination is the configured endpoint that receives the API's spans, and **Full content** is the destination setting under which prompts and responses are expected in those spans. When the setting is on and the text is still absent, the cause may lie with the organization and not with the destination. The organization might have a HIPAA or FERPA data-handling restriction with Anthropic. The useful next step is to find out whether either restriction is in place for the organization, because that is the known explanation for this symptom. An organization under HIPAA can export metadata.